An unusable customer-managed encryption key splits the behavior of Anthropic's Compliance API for local sessions, the sessions on users' machines. While the organization's key cannot be used, session metadata is still listed. Requests for local session transcript content, however, return 503 Service Unavailable, and the content is not served while the key remains in that state.